A dashboard engineer bumps a dependency, and the TypeScript build turns red on a line that has compiled for months. The server still sends exactly the same data.

```typescript
const temp = result.structuredContent?.temperature;
```

The cause is Model Context Protocol (MCP) proposal SEP-2106 (Final, created 2026-01-06). It widens the TypeScript type of a tool result's `structuredContent` field from `{ [key: string]: unknown }` to `unknown`, and TypeScript forbids property access on `unknown` without a narrowing guard. Bracket access such as `result.structuredContent?.["city"]` fails for the same reason.

The wire format is unchanged, so this is a source-breaking change for typed consumers only. It is also intentional: the earlier type was wrong whenever a tool returned a non-object. The engineer fixes the line by first checking that the value is a non-null object and not an array, then casting it to `Record<string, unknown>`.